Semantic Search was a Braintrust feature still in development at the time of Anthropic's case study of the recruiting platform. It lets recruiters search for candidates by writing natural language queries instead of applying rigid filters. The case study lists it among the key features into which Braintrust integrated Claude, alongside AIR (AI Recruiter) and the Job Description Generator.